**Add any other CA that a proxy might still serve** is a step in checking a Claude Enterprise MCP tunnel, and the Owner helps the engineer with it. It exists because the proxy can use an old certificate authority (CA) that the fingerprint command doesn't print. Add the old fingerprint from your records when a CA replacement failed or isn't finished, or a CA was lost, and a proxy might still serve the old server certificate. Proxies on added hosts count.